**From product integration to internal use**

Putting Claude into product offerings first, and into the hands of internal team members afterward, is the sequence described in one of Anthropic's Claude Enterprise case studies. The first step was an integration of Anthropic's API. Steady expansion across the organization followed, and later came the adoption of Claude for Work for team members across a variety of functions. The company that followed this order was GitLab, the DevSecOps software platform.